**Scope of the rate limit increase request actions (Claude Platform on AWS)**

`ListAccountRateLimitIncreaseRequests` and `CreateAccountRateLimitIncreaseRequest` are account-scoped IAM actions on Claude Platform on AWS. A statement whose `Resource` is a workspace ARN grants neither of them, so use `Resource: "*"`. No public API route maps to either action. They authorize seeing and using the **Request higher limits** button on the Claude Console **Rate limits** page.